**The Electron Meeting SDK module map in the Zoom plugin for Claude**

The partner-built Zoom plugin for Claude lives in the GitHub repository anthropics/knowledge-work-plugins, under `partner-built/zoom-plugin`. Its README describes it as a plugin for planning, building, and debugging Zoom integrations. Among its reference material for the Electron Meeting SDK is a module map, stored at `skills/meeting-sdk/electron/references/module-map.md` inside the plugin directory. The map is an index of reference files, one for each Zoom Electron SDK module, and it sorts those files into four groups: Bootstrap and auth, Core meeting controls, Settings, and Advanced/optional.

Every entry in the map is a file name of the form `module-<name>.md`, where the name is the module's own. The first group, Bootstrap and auth, is the smallest of the four and holds three entries:

- `module-zoom_electron_sdk.md`
- `module-zoom_auth.md`
- `module-zoom_meeting.md`

These stand for the modules `zoom_electron_sdk`, `zoom_auth` and `zoom_meeting`.

The second group, Core meeting controls, is twice as long. Its six modules all begin with the prefix `zoom_meeting_`, and the map lists them in this order:

1. `zoom_meeting_audio`
2. `zoom_meeting_video`
3. `zoom_meeting_share`
4. `zoom_meeting_participants_ctrl`
5. `zoom_meeting_chat`
6. `zoom_meeting_recording`

One placement is easy to get wrong. The plain `zoom_meeting` module shares its name with the prefix used throughout Core meeting controls, yet the map files it under Bootstrap and auth, next to `zoom_electron_sdk` and `zoom_auth`. A reader looking for `module-zoom_meeting.md` should therefore check the first group, while a reader looking for `module-zoom_meeting_chat.md` or `module-zoom_meeting_participants_ctrl.md` should check the second.